# Decision guide: was the archive refused or reported on?

Anthropic's Plugins API has an endpoint, Validate Plugin Marketplace Archive (`POST /v1/organizations/plugin_marketplaces/validate_archive`), that tests whether a `.zip` of a plugin marketplace would synchronize into claude.ai. Only Claude Enterprise organizations can call it. Claude Platform (Claude Console) organizations and organizations with HIPAA readiness enabled cannot. Its failures arrive in two ways, and the HTTP status says which one applies.

**An error status came back.** The request was refused and there is no report.

- With HTTP 400, check for the endpoint-specific code `unsupported_charset`. Also check the shape of the request: it must be `multipart/form-data` with the `.zip` in a field called `archive`, written in curl as `-F 'archive=@/path/to/archive'`. A missing filename, a second archive part or any extra form field also yields a 400.
- With HTTP 403, check for `sandbox_egress_restricted`, the other endpoint-specific code.
- In any other case, remember that those two codes are not the full list, because every method can also return the general HTTP errors.

**HTTP 200 came back.** The body is a report, and `valid` holds the outcome.

- When `manifest_error_code` is set, nothing could be validated. A value such as `marketplace_sync_manifest_not_found` belongs in this field. Seven codes call for trying the same request later: `marketplace_host_rate_limited`, `marketplace_host_server_error`, `marketplace_host_timeout`, `marketplace_host_unreachable`, `marketplace_repo_access_denied`, `marketplace_validate_deadline_exceeded` and `marketplace_validate_network_error`. Any other code usually means something to fix, which `manifest_error` describes. More codes may be added.
- When `manifest_error_code` is null and `valid` is false, read `plugin_errors` for the plugins that would be skipped.
- When `valid` is true, `plugin_warnings` may still have entries.